**Generic icons, silent slide videos, and a missing widget**

A sales trainer opens Claude on Monday and finds that every connector has the same plain icon, the video in her slide deck won't play, and the interactive panel that a connector usually shows has turned into an error line.

In Claude Desktop on third-party (3P), these three symptoms match the managed-configuration key `disableNonessentialServices` set to `true`. Connectors and websites show generic icons, and videos in slide decks don't play. An MCP App widget, the interactive element that a connector can display, is replaced by "There was a problem displaying content from" and the connector's name.

HTML files that Claude creates in the Claude tab still open in the app as working pages. In Claude Desktop 20.3155.0 or later, React files created there do too, shown without Anthropic's preview page. To get videos and widgets back, her administrator would return the key to its default, `false`.